Prompt caching is a feature of the Anthropic API that lets developers store frequently accessed context and reuse it between API calls. Large documents, instructions or examples can be kept this way, so the same information does not have to be sent with each request. In an announcement dated March 13, 2025, Anthropic stated that for long prompts the feature reduces costs by up to 90% and latency by up to 85%.